A capped `pause_turn` loop resends a Claude Messages API turn each time its server tools reach the iteration limit, up to a fixed number of requests, and hands back the last response. That response has two limits. It contains only the closing part of the turn, and its `stop_reason` can still be `pause_turn` if the cap ran out first. Save the paused responses when the whole turn must be displayed or the conversation will go on. This Python loop collects them:

```python
responses = []
container_id = None
for _ in range(5):
    response = client.messages.create(
        model="claude-opus-5-6",
        max_tokens=4096,
        messages=messages,
        tools=tools,
        container=container_id,
    )
    responses.append(response)
    if response.stop_reason != "pause_turn":
        break
    messages.append({"role": "assistant", "content": response.content})
    if response.container:
        container_id = response.container.id
```